Every time the data team at a retail chain merges a change to its Claude plugin repository, someone messages Tomás, the organization's Owner, asking him to go and click the refresh button. He does this several times a week.

Claude's **Sync automatically** setting removes that chore. In a Team or Enterprise organization, Tomás opens **Marketplaces** in **Organization settings**, selects the marketplace backed by that repository, and finds the setting in the page's **Sync** section. With it on, a sync begins whenever someone pushes to the repository's default branch. The setting depends on a webhook on the repository, so that has to be in place. The trigger is the default branch specifically, and there is no scheduled sync to fall back on; the manual **Re-sync** button is the only other way to sync the marketplace.